Structured outputs bridge unstructured text and program code on the Claude API. The developer attaches a JSON schema, a description of the wanted fields and their types, to the request. Claude's response then follows that schema. An invoice is a typical input: its number, date, customer name, line items and total come back as fields that code can read. The feature has stable status and works with supported models such as `claude-opus-5-6`.